**Does the anthropics/skills pptx skill force every title and every chart label in a deck to look identical, with no exceptions?**

Not quite, because both rules allow exceptions. Anthropic's pptx skill tells Claude that content slides with the title at the top must use the same title position, font, size and alignment on every slide. A different slide type can place its title differently, and the example given is a section divider with the title mid-slide.

For charts, axis and data labels use the same color, font and size on every chart in the deck. A label may vary only where a chart needs it, such as for a second axis, a highlighted series or a label sitting on a dark bar.